**Whom to ask when an organization has disabled dictation**

An administrator is the person to contact when dictation in Claude Code for VS Code is off for an organization. The question to put to them is whether the organization has voice dictation available. A developer who tries to speak a prompt in VS Code recognizes this case by the text that Claude Code displays: `Voice dictation is turned off by your organization`.